After two meal-kit companies merged, their shared menu-planning service ended up holding Claude API keys from both former businesses. An engineer suspects some requests still run under the old company's account. His current method is to compare the last few characters of each key against a sticky note.

A response header settles it. On February 10, 2025, Anthropic added `anthropic-organization-id` to all Claude API responses. Its value is the organization ID associated with the API key used in the request. The engineer can read that header from each response, write it to the service's logs, and raise an alert when the value differs from the surviving organization's ID. Because it was added to every API response, one check in the shared HTTP layer covers all of the service's Claude calls.